**Decision Guide: Which Claude Cowork Feature Fits Your Operations Need?**

**You want ready-made help with business operations.** Add the Operations plugin. It covers vendor management, process documentation, change management, capacity planning and compliance tracking, and it ships with skills such as `/vendor-review` and `/risk-assessment`.

**Your question is about operational risk.** Run `/risk-assessment` from the Operations plugin. It identifies, assesses and mitigates operational risks.

**The stock skill doesn't reflect how your team works.** Treat the plugin skill as a starting point and customize it in conversation, or save a finished task as a new skill:

```
Make what we've done in this task so far into a skill, or edit the /vendor-review skill with my feedback.
```

From then on the skill runs with your standards.

**Several category owners handle renewals.** Share your customized `/vendor-review`. It holds the team's fallback positions, its redline format and what Legal will and won't accept, so everyone prepares the same way.

**The work should happen without anyone remembering to start it.** Create a scheduled task, either by typing `/schedule` in the prompt or by opening Scheduled in the Cowork sidebar. This one drops a negotiation brief 60 days ahead of each renewal:

```
/schedule Every Monday at 9am, check the contracts spreadsheet for any vendor renewing in the next 60 days, run /vendor-review against that vendor's folder, and write the brief to Procurement/<vendor>-renewal-<year>/.
```